On the first run of a ferry-timetable helper, the developer sends a PDF to Anthropic, sees `false` and `null` in the logged reply, and wonders whether something went wrong. Comparing the log with a sample Files API upload response settles it:

```json
{
  "id": "file_011CNha8iCJcU1wXNR6q4V8w",
  "type": "file",
  "filename": "document.pdf",
  "mime_type": "application/pdf",
  "size_bytes": 1024000,
  "created_at": "2025-01-01T00:00:00Z",
  "downloadable": false,
  "expires_at": null
}
```

This JSON is the file object, the record that the Files API returns for a stored file. Both values that worried the developer appear in the sample too. `downloadable` is `false` for every file a developer uploads, since only files made by skills or the code execution tool can be downloaded. The `id` is what later Messages requests use as `file_id`. For the meaning of each field, `expires_at` included, the API reference describes the whole object.